**Is continuation of partial output guaranteed after a streamed refusal?**

*My users have already read a few paragraphs when the refusal lands.*

No, it's conditional. When the Claude SDK's client-side refusal fallback middleware (beta) retries a stream that ended with `stop_reason: "refusal"`, the fallback model continues the partial output only if the refusal allows it. The API can also reject that continuation form. In that case the middleware sends the retry once more without it, so design your display for both outcomes.

All of this assumes that a retry happens. A refusal partway through the output is retried only when it carries a credit token, which depends on the `fallback-credit-2026-07-01` beta. With no token at that point, every SDK returns the refusal to you.